`web_fetch` and `web_search` settings in Claude Managed Agents go through validation at two moments. The first comes when the configuration is submitted, on agent create or update or on a session request that supplies `tools`. The second comes when a session first initializes the tool. If a setting that passed earlier is no longer valid by then, the session emits a `session.error` event and its state becomes `idle`. It makes no further attempt on its own.